**Worked example: checking a custom skill reference before pinning a version (TypeScript)**

A developer maintains this Claude Managed Agents definition, created through the TypeScript SDK's beta namespace:

```ts
const agent = await client.beta.agents.create(
  {
    name: "Financial Agent",
    model: "claude-opus-5-6",
    system: "You are a financial analysis agent.",
    skills: [
      { type: "anthropic", skill_id: "xlsx" },
      { type: "custom", skill_id: "skill_abc123", version: "latest" },
    ],
  }
);
```

The two `skill_id` values are different kinds of identifier. The Anthropic skill is referenced by its name, `"xlsx"`. The custom skill is referenced by the ID that it has in the Claude Platform Skills API, `"skill_abc123"`. The developer wants to replace `"latest"` with a specific version number, which the `version` field also accepts, and uses three read calls to pick one.

First comes the skill itself. The operation for retrieving a single skill is `GET /v1/skills/{id}`, so the request is `GET /v1/skills/skill_abc123`.

Next, the developer needs the available versions. The pattern `GET /v1/skills/{id}/versions` becomes `GET /v1/skills/skill_abc123/versions`, which lists the versions of that skill.

Finally, the developer fetches the candidate alone using `GET /v1/skills/{id}/versions/{version}`, filling in the same skill ID and the chosen version. That version number then goes into the `version` field of the custom skill entry, while `type` and `skill_id` stay as they are.